**A new model next to an old one**

A wealth management team already has last quarter's workbook and sets up a managed-agent run to build another model. The team lead wants to know whether the new work is meant to land inside the existing file.

The xlsx-author skill, from the earnings-reviewer plugin in Anthropic's financial-services repository, sets a rule of one model per file. It instructs Claude: "Do not append to an existing workbook unless explicitly asked." The skill applies to headless runs, where Claude delivers an Excel file on disk instead of editing a live workbook, and it writes that file to `./out/<name>.xlsx`. By default the new model gets its own file there. If the team lead does want it added to last quarter's workbook, he has to say so explicitly in the request.